**Briefing: switches, interruptions and endings in the Zoom plugin's Contact Center scenarios**

Three of the Zoom Contact Center scenarios in the Zoom plugin, a partner-built plugin in Anthropic's knowledge-work-plugins repository, say what an integration should do when something changes partway through or comes to an end.

**The selected engagement changes.** In the agent notes app scenario, the event to watch is `onEngagementContextChange`. The app responds by swapping its UI state to the selected engagement.

**An engagement finishes.** The same notes app watches `onEngagementStatusChange`. A status of `end` is the cue to finalize or clear the engagement draft.

**A video session is interrupted.** The scenario for mobile chat and video with the native SDK has recovery from interruptions as part of its goal. For video, the app handles disconnect/rejoin links.

**A mobile flow closes.** The last step of that native SDK scenario is to end the flow and release the service resources.

**A new channel opens.** The campaign-mode channel router picks chat, video, ZVA or scheduled callback at runtime for each campaign. It gets campaigns by API key, looks at which channels a campaign has, and builds an item for the chosen channel with campaign mode. If an earlier service conflicts, the router releases it first and opens the new channel afterwards.

What gets cleaned up differs by scenario. The notes app deals with a draft, which is finalized or cleared at `end`. The mobile app and the router deal with services: the mobile app releases resources at the end of its flow, and the router releases a conflicting service ahead of opening another channel.